**Oops, I queued a message with a mistake in it. Can I get it back?**

*I'm using Claude Code on the web, and while Claude was busy I sent a follow-up naming the wrong file. It's sitting in the queue. Am I stuck with it?*

You can take it back as long as Claude hasn't read it yet. Claude Code 2.1.269 (September 11, 2026) added this for cloud sessions in Claude Code on the web. There are three ways to do it: remove the message from the queue, press Esc, or press Up. Whichever you choose, the text returns to the message box, where you can correct the file name and send it again.